`guide` is the default pedagogy posture, or teaching mode, of the `memo` skill in Anthropic's legal-clinic plugin (anthropics/claude-for-legal). Under it, Claude is instructed to produce the IRAC structure (Issue, Rule, Application, Conclusion) and the research-gap list. The student is asked to draft each rule statement from research rather than being given a framework, and Claude gives feedback on what the student wrote. An offer to fill in the framework rule for a section comes only after the student has tried once.